CA reuse under "Your own CA", a certificate option for a Claude Enterprise MCP tunnel, depends on three conditions. You created the certificate authority (CA) for this option, it's active on the tunnel, and setup hasn't refused it. When all three hold, as when several clusters share the CA, take its `ca.crt` and `ca.key` and skip the first two steps: creating a CA and adding it to the tunnel.